A task budget reaches Claude through two parts of one Messages API request: the `task_budget` object inside `output_config` and the required beta header `task-budgets-2026-03-13`. The budget is an advisory token total for a whole agentic loop, covering thinking, tool calls, tool results and output. It is in beta on select models. In this Python SDK request for Claude Opus 5.6, the header goes in `betas`:

```python
client = anthropic.Anthropic()

with client.beta.messages.stream(
    model="claude-opus-5-6",
    max_tokens=128000,
    output_config={
        "task_budget": {"type": "tokens", "total": 80000},
    },
    messages=[
        {"role": "user", "content": "Find the cause of the failing tests."}
    ],
    betas=["task-budgets-2026-03-13"],
) as stream:
    response = stream.get_final_message()
```